Anthropic's official tooling for building with the Claude API comes in four kinds. The `ant` CLI is a command-line tool for shell scripting and interactive use. The client SDKs are general-purpose Messages API clients in eight languages, with Rust in beta. The `anthropics/anthropic` Terraform provider manages Claude Platform resources as code. Finally, libraries and integrations are packages and compatibility layers that present Claude inside another framework's API surface rather than through the Messages API directly.